**Q: For a small team, I gather that fixed permissions per agent are acceptable as long as we keep reviewing them. Is that correct?**

That matches the Foundation tier in Anthropic's guide "Zero Trust for AI agents", the minimum viable level meant for smaller deployments or initial implementations. For privilege scoping, meaning when permissions apply and how long they last, Foundation calls for static least-privilege roles per agent function, closely aligned with role-based access control (RBAC). You define role boundaries during agent deployment, review and certify permissions periodically, and remove unused permissions during those reviews. The guide cautions that static permissions granted at deployment stay active indefinitely and create persistent exposure, which the higher tiers address with dynamic scoping.